Priyanka, a student browsing old conference demo code, opened a folder called `frontend-scaffold-template` and wanted to know whether it held a finished app or just a starting skeleton. The folder belongs to anthropics/riv2025-long-horizon-coding-agent-demo, an Anthropic GitHub repository built for the AWS re:Invent 2025 demo.

It is a skeleton: a React + TypeScript + Vite template. Its README says the template "provides a minimal setup to get React working in Vite with HMR and some ESLint rules." HMR is hot module replacement, and ESLint is the code linter.

Before copying it, she should know that the repository is archived and no longer maintained. Its code is provided as-is for reference, with no further updates, bug fixes or security patches, and issues and pull requests will not be reviewed.